**Ports 9464 and 8400 after the server chart upgrade**

Enabling the egress gateway of self-hosted Claude Managed Agents (`cma-egress`, the proxy for sandbox internet traffic) on Kubernetes includes an upgrade of the server Helm chart. That upgrade also adds a network policy over the servers' pods, and two of the ports it covers deserve a look beforehand, because the policy treats them in opposite ways.

Port 9464 is the metrics port, and the new policy closes it. An operator whose Prometheus scrapes that port names the namespace that Prometheus runs in through `server.telemetry.prometheus.scraper.namespace` in `cma-server-values.yaml`.

Port 8400 is the API's port, and the new policy admits every source there. Network policies add up: a connection gets through if any single policy admits it. Suppose a team has a policy that lets only its load balancer reach port 8400. After the upgrade, the chart's policy admits everyone, so the team's limit no longer has any effect.

The way to keep such a limit is to add `egressGateway.ownAPIPortPolicy: true` to `cma-server-values.yaml`, in the same edit that enables the server's side of the gateway. The team's own policies then have to allow three groups of sources on port 8400:

1. Its clients or its load balancer.
2. The sandboxes and the dispatcher, which are in the `cma` namespace.
3. Pods in the `cma-server` namespace that carry the label `anthropic.com/role: environment`.

This setting also changes how metrics are handled. With `ownAPIPortPolicy` set to `true`, the team doesn't set `scraper.namespace`. It allows the Prometheus scraper on port 9464 in its own policies instead.